An analyst starting coverage of a new company needs a report with a recommendation and price target, a financial model with projections and valuation, and a summary presentation for the investment committee. Claude can draft all three while examining the company's business model, competitive position, and financial performance. Recommended inputs include Aiera earnings transcripts, SEC filings on EDGAR, FactSet, CapIQ, or Daloopa fundamentals, and web searches for key developments. The Claude for Financial Services Skill behind this is initiating coverage research, which is in research preview and limited to users who sign up on the waitlist.